Zoom Video SDK callbacks such as `onSessionJoin` never fire on Windows unless the application processes Windows messages, according to the session join example in the partner-built Zoom plugin. After joining, the example therefore repeats a cycle: `PeekMessage(&msg, NULL, 0, 0, PM_REMOVE)` fetches each pending message, `TranslateMessage(&msg)` and `DispatchMessage(&msg)` handle it, and a `WM_QUIT` message triggers exit. Each pass ends with a short pause that prevents busy-waiting:

```cpp
std::this_thread::sleep_for(std::chrono::milliseconds(10));
```

This 10-millisecond cycle is the program's Windows message loop.